`CLAUDE_CODE_PROVIDER_MANAGED_BY_HOST` is set by platforms that embed Claude Code. When it is set, the host platform's model configuration takes precedence over the model settings in managed settings. One exception applies: a managed `availableModels` allowlist, which restricts the models users can select, remains in force unless the host supplies an allowlist of its own.